A Claude Managed Agents agent can draw on ready-made Claude Agent tools, tools from MCP servers, and custom tools handled on the client side. The ready-made set is identified as `agent_toolset_20260401`, and MCP tools as `mcp_toolset`. All three kinds are declared in one place when the agent is created: the optional `tools` array, whose maximum size is 256.